**Just inherited a working Claude Enterprise MCP tunnel. Is there anything with a shelf life that I should put on my calendar?**

Yes, three items: the connect token, the server certificate, and the certificate authority (CA). Your organization is responsible for tracking their expiry dates and replacing each one in time.

Each has a role in the connection. The tunnel client authenticates its outbound TLS connection with the connect token. Your proxy presents the server certificate, and Anthropic verifies it against the tunnel's CA certificates that aren't revoked or expired, so an expired CA no longer counts in that verification. Find the expiry date of all three and schedule each replacement ahead of its date.